**Does the claude-cookbooks review-issue command fetch only an issue's title and body? I assumed it skips the comment thread.**

It fetches the comments too. Step 1 of `.claude/commands/review-issue.md` in anthropics/claude-cookbooks is to get the issue details including comments, using the GitHub CLI:

```bash
gh issue view $ARGUMENTS --repo anthropics/claude-cookbooks --json number,title,body,author,labels,state,comments,createdAt
```

Here `$ARGUMENTS` is the issue number passed to the command. The `--json` list requests eight fields: `number`, `title`, `body`, `author`, `labels`, `state`, `comments` and `createdAt`. Claude gathers this context first, then moves on to classifying the issue by type.